# Questions and Answers: Voice Attributes in the Brand Voice Plugin

**Where do voice attributes appear in the plugin's examples?**
Tribe AI's Brand Voice plugin has a brand-voice-enforcement skill with before/after examples for a fictional B2B SaaS company. Each rewrite is annotated with the voice attributes, such as Confident or Direct, that account for the changes.

**Which attributes drive the LinkedIn post?**
There are four. It is Data-driven because a statistic replaces "excited to announce" as the opener, and Confident because it cites specific research. It is Innovative in describing what is new without hype. It is also NOT hype-driven: the claim that a feature will "change the way sales teams work" gives way to measurable outcomes.

**Which attributes drive the internal Slack message?**
Three are listed. The original vaguely asks colleagues to "please refer to" the brand guidelines. The rewrite is Direct in naming the specific changes, Data-driven in giving differentiators with numbers, and Approachable in its casual, helpful tone. It also tells readers where the updated document is pinned and invites their questions. Data-driven is the one attribute that the two examples share.

**Are internal messages exempt from brand voice?**
No. The examples state a key principle that internal communications may be less polished, yet voice attributes apply to them all the same.

**How is Claude told to use the examples?**
The skill gives five steps. Claude first finds the example closest to the content type, then notes the voice attributes most active for it, then applies the tone settings of formality, energy and technical depth. The fourth step checks that the content stays inside the "We Are Not" boundaries. The fifth verifies terminology compliance, meaning that preferred terms are used and prohibited terms are absent.